"Handled" is the part of the inbox-manager digest that reports mail needing nothing from the business owner. The inbox-manager skill, in Anthropic's Small Business plugin, specifies a single count with categories here instead of an itemized list. A fixed suffix closes it so that the owner knows what "handled" means: "filed and archived — nothing needs you; ask to see any category."